**Connectivity check for a Claude Tag AWS role**

The connectivity check confirms that Claude can sign in to a connected IAM role. In a new thread in a channel where the connection applies, ask Claude to run:

```bash
curl -sS -o /tmp/resp.txt -w '%{http_code}' 'https://sts.amazonaws.com/?Action=GetCallerIdentity&Version=2011-06-15'
```

A printed status of 200 shows a successful sign-in. The role needs no permissions policy for this call, but `sts.amazonaws.com` has to be under the connection's **Allowed hosts**. Take that host out again after the check passes, since Claude can send any STS request signed with the role's credentials for as long as it stays listed.